`client.organization().service_accounts()` is the Rust SDK's route to the Claude Admin API endpoints for Workload Identity Federation service accounts, the non-human identities behind federated tokens. Python shares the snake_case spelling. TypeScript, Java, and PHP use camelCase, and C# and Go use PascalCase.

```
Rust        client.organization().service_accounts()
Python      client.organization.service_accounts
TypeScript  client.organization.serviceAccounts
Java        client.organization().serviceAccounts()
PHP         $client->organization->serviceAccounts
C#, Go      client.Organization.ServiceAccounts
```